The large-output check tests the grader, meaning the function that turns an output into a score, in an eval of a Claude API application. It confirms that the grader can process the longest output a model might plausibly produce. Cutting that output short, running out of time on it, or crashing on it each counts as a defect in the grader. The requirement covers every kind of grader: exact match, unit test, end-state check or LLM judge.